An internal IT helpdesk bot runs on Microsoft Foundry with an Azure-hosted deployment of Claude Opus 5. The developer assumes that upgrading to Claude Opus 5.6 means editing one string while everything else stays in place.

On Microsoft Foundry there are two steps. First, create a Claude Opus 5.6 deployment. Then send that deployment's name as the model ID in requests.

Hosting changes as well. Claude Opus 5.6 on Microsoft Foundry is hosted only on Anthropic, so leaving the Azure-hosted deployment changes where the bot's prompts are processed. The same holds for anyone moving from an Azure-hosted deployment of Claude Opus 5.5, Claude Opus 4.8, Claude Sonnet 5.6, Claude Sonnet 5.5 or Claude Sonnet 5. The developer should note the new processing location as part of the upgrade plan.